**Moving from the tool runner to async tools**

*Our Claude agent is built on the SDK's tool runner. One tool takes minutes, so I plan to switch on async tools and leave the rest of the code alone. Which option do I pass to the runner?*

No option does this, because the Claude SDK's tool runner doesn't support async tools. Async tools let a slow tool call keep running in the background and report its final result later. To use them, your program needs its own loop that calls the Messages API directly.

The SDK client is still what you call the API with. In Python, you create `anthropic.Anthropic()`, declare your tools plus the wait tool, and write the code that starts background work, answers wait calls, sends late results, and ends stopped calls. The model must be one that supports async tools.